# Troubleshooting: List Federation Issuers (Claude API)

This entry covers two problems with `GET /v1/organizations/federation_issuers`, the Claude API endpoint that lists an organization's federation issuers.

## The request is refused although I sent an Admin API key

**Cause.** This endpoint does not accept Admin API keys. It authenticates only with an OAuth access token that has the `org:admin` scope.

**Fix.** Obtain a token with the right scope. One route is the `ant` command:

```bash
ant auth login --scope org:admin
```

The other route is a workload identity federation rule that yields a token with `org:admin`. Send the resulting token in the `Authorization: Bearer` header.

## An issuer I know about is missing from the list

**Possible cause.** The issuer may have been archived. The optional boolean query parameter `include_archived` defaults to false, and archived issuers stay out of the results unless it is true.

**Fix.** Repeat the request with the parameter set, where `$OAUTH_TOKEN` holds your `org:admin` token:

```bash
curl "https://api.anthropic.com/v1/organizations/federation_issuers?include_archived=true" \
    -H "Authorization: Bearer $OAUTH_TOKEN"
```

Once the issuer shows up, look at its history fields. The sample 200 response shows three pairs on an issuer: `created_at` with `created_by_actor_id`, `updated_at` with `updated_by_actor_id`, and `archived_at` with `archived_by_actor_id`. The last pair is the one to read when checking an archived record.

If the issuer is still absent, check whether `next_page` in the response is a string, since the record may sit on a later page.